After moving Messages API code to Claude Sonnet 5.6, a developer may see a 400 error that reads `"thinking.type.enabled" is not supported for this model. Use "thinking.type.adaptive" and "output_config.effort" to control thinking behavior.` The cause is a request that still caps thinking at a set number of tokens, as code written for a model such as Claude Sonnet 4.6 could do. That cap is the thinking budget, written as `thinking: {"type": "enabled", "budget_tokens": N}`, and Claude Sonnet 5.6 rejects it.